**What are `speed` and `usage.speed`, and when did `ant` get them?**

*A colleague mentioned a speed setting on Messages. My CLI is from early October 2026 and I can't find it. Was it added later?*

Yes, it came in mid-October. Version 1.42.0 of the Anthropic CLI (`ant`), released 2026-10-15, added two related items to Messages. One is the `speed` parameter. The other is the `usage.speed` field, which sits inside a message's `usage` data. Both arrived in that single release. A build from earlier that month, such as 1.39.0 (2026-10-07), 1.40.0 (2026-10-09) or 1.41.0 (2026-10-14), predates them, so upgrade to 1.42.0 or later.